**`product` values on the analytics `/artifacts` endpoint**

On `/artifacts`, one of the Claude API's organization analytics endpoints, the `product` dimension takes four values: `chat`, `claude_code`, `cowork` and `chat_cowork_unified` (Chat and Cowork unified). These correspond to the surfaces that create artifacts. Of the five canonical Cost & Usage product names, `office_agent` is the one that does not occur there, although it can appear in Get Connector Usage rows grouped by `product`.